**How to get ready to use the solstone connector with Claude**

The solstone connector lets Claude work from a solstone journal, meaning the people, projects and conversations that a user keeps on their own computer. solstone is an open-source personal journal platform. These steps follow the requirements in its Claude marketplace listing.

1. **Have the journal on a supported computer.** The connector needs the solstone journal on a Mac, Windows or Linux machine.

2. **Give the journal an address.** The listing calls for solstone.me, a paid service that provides your journal with an address Claude can reach. solstone's statement about this service is that "it relays what passes and can't read it."

3. **Consult the setup guide if your route differs.** If you reach your journal another way, go to support.solstone.app. The setup guide there covers both approaches, the solstone.me route and the alternative.

4. **Add the connector.** The listing is at claude.com/marketplace/plugins/solstone, and it carries an "Add to Claude" link that opens in a new tab.

5. **Try saving a note.** Ask Claude to remember something. With the connector in place, solstone says, Claude saves a note in your solstone journal.

One distinction matters when planning for cost: solstone itself is described as open source, while solstone.me, the service that supplies the reachable address, is described as paid.